**Q: What ways can I give Anthropic's differentiation skill the social studies lesson I want adapted, and what if I don't have one ready?**

The `k12-lesson-differentiation` skill's social studies reference recognizes four scenarios. In Scenario A, a lesson was already produced or discussed in the conversation, and Claude is to use it directly without asking for it again. Scenario B covers an uploaded lesson, and Scenario B2 a lesson linked by URL. Scenario C applies when no lesson is present, and Claude is to ask before proceeding:

> "Happy to differentiate. Do you have a specific lesson in mind? You can paste it, share a file, or tell me the grade + topic + standard and I'll work from that."

If the state is unknown too, the question should also ask for it.